**Size, coverage and financial standing of an applicant**

How large an organization's yearly budget or revenue is, how many staff it has and what area it serves are questions a grant or bid file has to answer. So are its bonding capacity, its insurance carriers and limits, its audit status and latest audit date, and its indirect cost rate, noted as federally negotiated or not. Adequacy of the accounting system is added in cases where a funder tests for it. In Anthropic's Small Business plugin, the grant-rfp-writer skill files these answers under the capacity part of its organization profile.